A wedding photographer paid her second shooters and an album designer through an online wallet all year. The same account also holds a birthday gift to her sister and a few refunds. She now needs a clean list of who was paid for work.

The tax-season-organizer skill in Anthropic's Small Business plugin covers this in its year-end mode, which prepares a US 1099 contractor list. For PayPal, it tells Claude to pull all "Goods & Services" payments sent, not received, for the tax year. Claude captures four fields: recipient name or email, the total amount per recipient aggregated for the year, transaction type ("Payment" or "Business Payment"), and date.

Four kinds of activity are excluded: personal payments ("Friends & Family"), refunds, disputes, and transfers to the business's own accounts. A gift sent as Friends & Family therefore stays off the list, and so do the refunds.